A freelance translator named Tomasz keeps losing his place. He is discussing a project with Claude, then switches to his mail to check what a client wrote, copies a paragraph back, and switches again to type a reply. He wants to stay in one window.

The Spark plugin from the Claude marketplace is built for this pattern. With Claude connected to Spark on macOS or Windows, Tomasz can ask about his inbox and then let Claude do the work inside the same conversation: reading threads, organizing the inbox and drafting replies. He might ask what the agency said in its last message, have Claude read the thread, and then request a draft answer. Drafting and inbox triage depend on write access, which he has to enable for the account in Spark Desktop > Settings > AI Agents.